Searching error text for the words "Too many large" is how a mapping startup's transcript fetcher spots one unusual 429 from Anthropic's Compliance API. The check is fragile, since message text might be reworded.

A stable marker exists: `error.details.error_code` holds `transcript_read_server_busy`. This 429 comes from no request budget. It means too many large session transcripts are being read at once, and the organization has not exceeded the shared limit or any other. The status code and the `rate_limit_error` type match real rate-limit responses, so neither can separate the two cases.

```python
def is_server_busy(status, body):
    details = body["error"].get("details") or {}
    return status == 429 and details.get("error_code") == "transcript_read_server_busy"
```

Only the local session messages endpoint, for sessions run on users' machines, returns it.